After a week of writing his own instructions for an AI model, a first-year teacher building a quiz-feedback helper asks whether a machine-written version would beat his beginner attempts, and whether he would be stuck with it if it missed the mark.

Anthropic's May 20, 2024 announcement of the prompt generator in the Anthropic Console speaks to both questions. The feature has Claude write a prompt template from a description of the task. According to Anthropic, the generated prompts do not always produce perfect results, but they often outperform prompts hand-written by people who are new to prompt engineering. That comparison is with newcomers, and the word is "often," not always.

He would not be locked in either. The generated templates are editable, so he can quickly tweak the wording where the feedback falls short of what he wants.